**Q: Total beginner here. People discussing evals for Claude apps keep saying "grader." Is that a person, a model, or what?**

The grader is the function that turns a model output into a score. It can take several forms:

- **Exact match:** the output is compared with an expected answer.
- **Unit test:** tests run against what the model produced.
- **End-state check:** code inspects what an agent left behind in its environment, such as files or rows.
- **LLM judge:** another model call reads the output and scores it.

So a model is one option among several. The grader is distinct from the cases (the tasks being asked) and from the harness (the scaffolding that runs them), and it needs its own checks for soundness.